# Extension points in Claude Code 2.1.83: hooks, agents, plugins and memory

Claude Code can be extended through hooks, agents and plugins, and it keeps a memory index. Version 2.1.83 changed each of these.

Hooks run in response to named events. The release added two events, `CwdChanged` and `FileChanged`, intended for reactive environment management. The tool direnv is the example given for this use.

Agents carry frontmatter, the block of fields at the top of their definition. From 2.1.83 an agent can declare `initialPrompt` there, and Claude Code auto-submits it as the first turn. For background tasks, the release deprecated the `TaskOutput` tool. The preferred method is to use the `Read` tool on the background task's output file path.

Plugins gained externally available options through `manifest.userConfig`. A plugin can prompt for its configuration at the moment it is enabled. Values marked `sensitive: true` are stored in a place that depends on the platform:

| Platform | Storage for `sensitive: true` values |
|---|---|
| macOS | Keychain |
| Other platforms | Protected credentials file |

The memory index is a file named `MEMORY.md`. It already truncated at 200 lines, and 2.1.83 added a size limit of 25KB as well. An index with fewer than 200 lines can therefore still be truncated if it is larger than 25KB.